Yesterday, Tab suggestions for Claude API commands worked in a PowerShell window belonging to the developer of a church-choir scheduling tool. Today, in a new window, they are gone, and she is scrolling through history for the line that enabled them.

`ant`, the Claude API's command-line tool, has two PowerShell commands for completion. This one generates the script and loads it right away:

```powershell
ant '@completion' pwsh | Out-String | Invoke-Expression
```

To make completion persist across sessions, the script is appended to the PowerShell profile:

```powershell
ant '@completion' pwsh >> $PROFILE
```

The second command is the one she was missing. Two details matter when typing either line. The shell name is `pwsh`, and `@completion` is wrapped in single quotes in both PowerShell commands, unlike the bash, zsh and fish versions, which write it bare.